**Migrating custom tool execution to the Managed Agents session tool runner (TypeScript)**

In a hand-written loop for Claude Managed Agents, your code receives each `agent.custom_tool_use` event, reads `event.name` and `event.input`, consults `evaluated_permission` to learn whether it may run the tool, and posts the result. The session tool runner, under `client.beta.sessions.events` in the Anthropic TypeScript SDK, takes over part of that work.

**Step 1: upgrade.** Install the latest `@anthropic-ai/sdk` first. An older runner can execute a call that was denied.

**Step 2: wrap each tool.** Give it the same `name` that the custom tool has on the agent.

```typescript
import { betaZodTool } from "@anthropic-ai/sdk/helpers/beta/zod";
import { z } from "zod/v4";

const runTests = betaZodTool({
  name: "run_tests",
  description: "Run the test suite",
  inputSchema: z.object({ test_path: z.string() }),
  run: async () => "All 42 tests passed.",
});
```

**Step 3: remove execution from your loop.** The runner runs allowed custom calls, sends their results and reconnects.

**Step 4: keep the loop itself.** The runner neither sends confirmations nor shows the agent's messages, so both run side by side. Your loop still sends the `user.message`, and its confirmation branch now includes custom tools. You write `approve()`, which asks a person or applies your rule, and denies when the run is unattended.

```typescript
case "agent.custom_tool_use":
case "agent.tool_use":
case "agent.mcp_tool_use":
  if (event.evaluated_permission === "ask") {
    await client.beta.sessions.events.send(session.id, {
      events: [{
        type: "user.tool_confirmation",
        tool_use_id: event.id,
        result: (await approve(event)) ? "allow" : "deny",
      }],
    });
  }
  break;
```

This branch only confirms or refuses, and running the tool is left to the runner.